**Repo has hooks and an `.mcp.json`. Both active in Claude Tag, same as the rest of the Claude Code config?**

Neither one is. When Claude Tag clones a granted GitHub repository into a session, any hooks in that repository's `.claude/settings.json` don't run there. The repository's `.mcp.json` file is never loaded at all. Don't plan on either of them doing anything while Claude works on the code in a Claude Tag session.

Other parts of the Claude Code configuration do carry over. On the turn after the clone finishes, Claude Tag loads `CLAUDE.md`, `.claude/CLAUDE.md`, and `.claude/rules/*.md` as project context, and it loads the skills in `.claude/skills/` so that Claude can use them in the session.